Rocket Lawyer's plugin for Claude matches users with attorneys based on a description of their matter. According to its Claude marketplace listing, a person who has a legal question, or a situation that calls for an attorney's judgment, describes it to Claude and is matched with a Rocket Lawyer attorney. The listing says that the matched attorney is one in the user's jurisdiction.